Priya maintains a collection of tutorial notebooks, and every few weeks a contributor's pull request arrives with a dead URL or a link to a questionable site. She wonders whether Anthropic's own example repository has a ready-made instruction for catching such things during review.

It does. The anthropics/claude-cookbooks repository on GitHub, which offers code and guides for building with Claude, contains a command file at `.claude/commands/link-review.md`. Its frontmatter, the metadata block at the top of the file, states the purpose in one line:

```
description: Review links in changed files for quality and security issues
```

That description fits her problem: the command is aimed at the links in files that a change touches, and it covers both quality and security. Priya can open `.claude/commands/link-review.md` in claude-cookbooks and read the full instructions there.